The Compliance API and an always-allow Inference hooks server are alternative ways to capture Claude transcripts, and they differ in who starts the exchange. With the Compliance API, your system polls. With Inference hooks, Anthropic starts it by sending each frame, the payload that holds the transcript, to your HTTPS server in real time. Your server returns `{"action": "allow"}` without conditions and then saves the frame. That makes the hooks route push-based. It is open only to Claude Enterprise organizations, since Inference hooks are limited to them.